**Which credential does a cloud-platform worker log in with?**

*New here. A colleague's notes on self-hosted Claude Managed Agents say the worker needs `ANTHROPIC_ENVIRONMENT_KEY`. We access Claude through our cloud provider, though. Do those notes apply to us?*

That part doesn't. `ANTHROPIC_ENVIRONMENT_KEY` is the environment service key, which authorizes a worker to poll its environment's work queue and submit results back to sessions. When you use Managed Agents through a cloud platform, the worker authenticates with that platform's own credentials in place of the key. Managed Agents is in beta on Claude Platform on AWS and on Claude Models on Google Cloud (Anthropic managed). Since the cloud credentials are what the worker signs in with, keep tool calls away from them and from the cloud metadata server, whichever platform you're on.